**Decision guide: which `remoteFileDownloads` value wins in Claude Desktop**

The `remoteFileDownloads` key limits the files that Claude Desktop users can download from an SSH host or a WSL Code session. It can come from a device-management profile or policy, from the Enterprise Admin Console, from a bootstrap response, or from the in-app configuration window. When several of these disagree, look at what else is in the device's profile.

**Does the device have a profile or policy that holds the key?**
If it does not, and the device uses the Enterprise Admin Console, the console's value applies.

**Is that profile made up only of app-behavior keys?**
App-behavior keys are a category of Claude Desktop settings that excludes inference provider and bootstrap keys. When the profile contains nothing outside that category, its `remoteFileDownloads` value beats the console, a bootstrap server, and the in-app window. The rest of the user's or the console's configuration remains in effect. This is the one case in which the console's value gives way to the device.

**Does the profile include any other key, such as an inference provider or bootstrap key?**
Then the profile's value alone is not enough. Put the same value in the bootstrap response or the console as well. A bootstrap server or console that omits `remoteFileDownloads` overrides the profile, and Claude Desktop treats the key as unset. On a device configured by a bootstrap server or the console, unset means `limited`, so a profile that says `none` would end up allowing limited downloads.

In short, choose an app-behavior-only profile to pin the value over other sources, and keep the values matched when the profile carries provider or bootstrap keys.